**Sent Claude Fable 5.1 history to Claude Fable 5. Status 200, no diagnosis header. How do I know whether any thinking was left out?**

Those signals won't tell you. The diagnosis header belongs to the prefix check, which tests for edited history, and a model switch is handled by a separate check. As of 2026-09-03, replaying Claude Fable 5.1's thinking blocks to Claude Fable 5 or Claude Opus 5 on the Claude API produced no 400 in either `prefix_mismatch_behavior` mode, `"error"` or `"drop_block"`.

Those older models cannot read the blocks, so the API omits them from that call. With the preserved-thinking beta header on, each omitted block is listed:

```
{"type": "thinking_dropped", "reason": "model_binding_mismatch", "path": ...}
```